**When to leave the Console and use the Admin API**

A customer's user profile can't be added to a bucket after connection, so it has to be set during registration. The Claude Console's **Connect storage** dialog box may lack the checkbox labeled **Use this storage destination exclusively for one of your customers**. In that case, cancel rather than continue. The alternative route for a customer's Enterprise Frontier Safeguards (EFS) bucket on Claude Platform is the Admin API call `POST /v1/organizations/external_storage`.